**Scope of `attributionProjectPolicy`**

`attributionProjectPolicy`, which holds an organization's default claude.ai Project for Claude Code usage reports, has managed scope only. Claude Code ignores the key in user settings (`~/.claude/settings.json`), project settings (`.claude/settings.json`), local settings (`.claude/settings.local.json`), and anything passed with `--settings`. On Windows it is also ignored in the HKCU registry, which users can write to. The key requires Claude Code v2.1.305 or later.